**What do I have to undo to get voice dictation or Remote Control back in Claude Code after using an LLM gateway?**

Log in with claude.ai, then unset the gateway variables that the feature checks:

* **Voice dictation**: unset the gateway credential.
* **Remote Control**: unset the gateway credential and also `ANTHROPIC_BASE_URL`.

The gateway credential is whichever of `ANTHROPIC_API_KEY`, `ANTHROPIC_AUTH_TOKEN`, or an `apiKeyHelper` is active. Remote Control needs the extra step because it's disabled while the base URL points at a non-Anthropic host.

One exception applies: with company sign-in, where your organization has you sign in to the gateway with your company account, both features stay unavailable. To see what is still blocking Remote Control, read its section in `claude doctor`.